**What makes the Claude Java SDK consider a class "empty" for structured outputs? Mine clearly has fields in it.**

Having fields isn't enough, because they must produce schema properties. Every class needs at least one property, and the SDK raises a validation error when nothing qualifies. By default only `public` fields and `public` getters count. Check your class against these cases:

- It has no fields or getter methods at all.
- Each `public` member is annotated with `@JsonIgnore`.
- None of the non-`public` members has `@JsonProperty`.

This class has two fields and still yields no properties:

```java
static class Verdict {
    @JsonIgnore
    public String notes;

    private boolean approved;
}
```

Putting `@JsonProperty` on `approved`, or removing `@JsonIgnore` from `notes`, gives the schema a property. A `Map`-typed field also triggers the error, because it produces an empty `"properties"` field.